Which version of Anthropic's Business Associate Agreement (BAA) is your enablement tied to? If you set it up yourself in the Claude Console, it is exactly the version you downloaded. The Console gates the process, making each step available once you have downloaded the prior document, and the documents are the BAA and the HIPAA Implementation Guide. You accept as an authorized legal representative of your organization, and the result can't be turned off afterward. This sequence is the self-serve setup for HIPAA readiness on the Claude API.